Turning on file editing in a Claude API request takes only two fields, because Claude fills in the complete tool specification on its own. Those fields, `type` and `name`, form the schema stub of the text editor tool. The stub is required in requests even though the main schema is built into Claude, and its contents vary by model. For a model name beginning with "claude-3", the Claude Academy course "Building with the Claude API" uses this one:

```python
{
    "type": "text_editor_20250124",
    "name": "str_replace_editor",
}
```